A plugin for a CAD program offers a Claude-based drafting helper. When the program opens, the plugin primes the helper's instructions with a stripped-down call, yet the designer's first real question shows no reuse at all.

Two things decide whether real traffic hits an entry written by prompt cache pre-warming, the `max_tokens: 0` Messages API request that stores a prefix in advance. The first is placement: the `cache_control` breakpoint belongs on the last block shared with the follow-up request, typically the system prompt or tool definitions, and not on the placeholder user message. The second is configuration: the pre-warm should use the same thinking configuration and `output_config.effort` as the follow-ups. Those values are rendered into the prompt, so a stripped-down call with different settings can write an entry that designers' requests never hit. A `max_tokens: 0` request is rejected if it sets `thinking.type: "enabled"`.